Edit access in Claude Design supports simultaneous work. Several people given "Can edit" through Share can be on the same canvas at once, and each of them sees what the others change as it happens. The canvas is the pan-and-zoom surface where each screen of the prototype sits on its own artboard. Changes save as they are made, so there is no Save button to press.